**Troubleshooting: a receiver refuses agent tokens from self-hosted Claude Managed Agents**

*Symptom.* An agent's MCP calls fail at the receiver, the MCP server or gateway that checks the server-signed agent identity token against your published public keys.

**The receiver wasn't ready.** Calls can fail when an agent begins sending tokens before the receiver is set up to accept them. Finish the receiver's setup first.

**The issuer URL is wrong.** The issuer URL is where you publish public keys and where receivers fetch them. It has to use `https://`, carry no path or trailing slash, and sit on a hostname that you can keep. `https://agents.example.com` fits, while `https://agents.example.com/` and `https://example.com/agents` don't. Your Managed Agents server's address is also unsuitable, since the server doesn't serve keys at the paths receivers request. A static web host is enough.

**The files are served incorrectly.** `./cma-server export-issuer -out issuer-files`, run with `CMA_AGENT_IDENTITY__ISSUER` and `CMA_AGENT_IDENTITY__KEY_FILE` set, writes the public keys under `issuer-files/.well-known/`. Confirm that `issuer-files` is served at the hostname's root with the content type `application/json`.

**Someone repeated the setup.** This command creates the key, after `mkdir -m 700 agent-identity`:

```bash
openssl genpkey -algorithm RSA -pkeyopt rsa_keygen_bits:2048 -out agent-identity/signing-key.pem
```

Running it and the export a second time can replace the key file and publish another key. Receivers then turn away the tokens that your servers sign.

**An upgrade was rolled back after a key change.** The old release boots from its old values files or Compose directory, which may hold or name an earlier key. Before such a rollback, put the key in use and its files in its place, and make `published_key_files` match the settings in use. The old list can bring a leaked key back into your key set.